**Q: Generated agent or hand-edited: when should I step in myself?**

The AI-Assisted Agent Generation Template in the plugin-dev plugin for Claude Code (anthropics/claude-plugins-official) recommends using both approaches in order: "Start with generation, then refine manually for best results." It lists five situations that call for editing a generated agent by hand. Edit it when you need very specific project patterns, when you require custom tool combinations, when you want a unique persona or style, when you are integrating it with existing agents, or when you need precise triggering conditions. The edits go into the Markdown agent file built from Claude's JSON output, which the template places at `agents/[identifier].md`.